Chat errors can appear in the browser even though the web server looks fine when running the Claude Managed Agents × CopilotKit finance assistant, the copilot-kit-ag-ui quickstart. The place to look in that case is the log output of the server listening on :8787. That server is where the Vite dev proxy sends requests made to `/api/copilotkit`.